**No and `Esc` at a prompt while Code Mode code runs**

**No** has two meanings at a permission prompt for a tool call made by running code in Claude Code's experimental Code Mode. Without a comment, **No** stops the code, as does `Esc`, and changes from calls that already finished stay in place. With a comment, **No** refuses that call, and the code can continue with its other calls. These results apply to prompts that aren't labeled as coming from a subagent.